Whom should an engineer ask for access when building a script that lists a Claude Enterprise organization's plugins through the Plugins API? The request goes to the organization's primary owner. For listing, which uses `GET`, the `read:plugins` scope is accepted, and a script that also uploads or deletes with `POST` or `DELETE` can use `write:plugins`. Certain endpoints take additional scopes. What the primary owner creates is a scoped Enterprise Admin API key.